In the Claude SDKs, client-side fallback is a beta piece of middleware, meaning code that runs around each request the client sends. Its job is to catch a refused request and try it again on the next model in a list that the developer provides. The retry happens inside the SDK itself. A developer configures it a single time, on the client object, and users then receive an answer even though the application contains no retry logic of its own.